Some programs need only the words of Claude's answer, while others must treat thinking, text and tool use differently. The Anthropic Python SDK's `messages.stream()` helper serves both kinds of Claude API client from one stream object. A program that just displays the answer loops over `stream.text_stream`. One that has to know what sort of content is arriving writes `for event in stream:` and inspects `event.type`, which takes values such as `content_block_start` and `content_block_delta`.